**What is kept when Claude follows a JSON schema**

One item is cached when a request uses Claude structured outputs: the JSON schema, which stays for up to 24 hours counted from when it was last used. Neither the prompt nor Claude's output is stored. Tools marked `strict: true` (strict tool use) share the grammar pipeline and get identical treatment. This arrangement is listed as qualified eligibility for zero data retention (ZDR), with restrictions on Covered Models.